When an agency's telemetry collector is unreachable or rejects requests, members using Claude Desktop with Claude for Government are shown no error, and the app continues to work. An administrator looking for the settings that control where telemetry goes should not look at the device. After sign-in, and after the app has loaded the member's configuration, locally set telemetry values have no effect, and the app follows only the configuration delivered by Claude for Government.